**`stop_reason` handling in the Claude Cookbook's agentic search loop**

`stop_reason`, the Messages API field that says why a response ended, drives the Claude Cookbook's Python agentic search loop. On `end_turn` the loop joins the text blocks into the final answer and returns. On `pause_turn` (a checkpoint after server-side tool iterations) or `max_tokens` it calls the API again. Any other value raises a `RuntimeError`, as does running through `max_turns`, which defaults to 100 in the harness. In shortened form:

```python
for turn in range(max_turns):
    with client.beta.messages.stream(**request) as stream:
        response = stream.get_final_message()
    # ... append the response to messages ...
    if response.stop_reason == "end_turn":
        final_text = "".join(
            b.text for b in response.content if getattr(b, "type", "") == "text"
        )
        return {"text": final_text}
    if response.stop_reason not in ("pause_turn", "max_tokens"):
        raise RuntimeError(f"unexpected stop_reason={response.stop_reason}")
raise RuntimeError(f"did not finish within {max_turns} turns")
```